# The SAST Evaluation Tool in claude-code-security-review

Anthropic's GitHub repository anthropics/claude-code-security-review holds the Claude Code Security Reviewer, a GitHub Action that uses Claude to analyze code changes for security vulnerabilities. The repository's `claudecode/evals` directory contains a second utility, the SAST Evaluation Tool. SAST stands for Static Application Security Testing, and the utility evaluates the repository's SAST tool on individual GitHub pull requests (PRs).

## Purpose

The evaluation tool can run the Claude Code Security Reviewer on any GitHub PR so that the resulting security findings can be analyzed. Its README names three uses: testing the tool on specific PRs, evaluating performance and accuracy, and debugging security analysis issues.

## Repository management

Git worktrees, which are additional working directories attached to a single clone, give the tool an efficient way to manage repositories. The design has four parts:

- The repository is cloned once, and that clone serves as a base.
- Each PR evaluation gets its own lightweight worktree.
- The SAST audit runs inside the worktree that belongs to that PR.
- Cleanup of worktrees is handled automatically.

## Results

An evaluation produces a JSON file in the tool's output directory. The file records whether the run succeeded or failed, runtime metrics, and a count of security findings. It also holds the detailed findings, which give the file, line, severity and description. The README offers `pr_example_repo_123.json` as an example of an output file name.